**Spend limit versus throughput limit in Claude Tag**

The spend limit and the throughput limit are separate controls on Claude Tag, Claude working in Slack on Team and Enterprise plans. When work would cross a spend limit, Claude Tag declines it and tells the requester in the thread; the requester can ask an Owner to raise the limit or add to the usage balance. The throughput limit pauses work instead. Its reply names a short wait, and raising the spend limit doesn't clear it.